**If a parameter shows up by name in my CAD feature tree, it controls the geometry, right?**

Not necessarily. The parametric check reference for the design-space-explore skill in Anthropic's Claude for Manufacturing plugin warns that a dimension can look like a parameter and drive nothing. A hole pattern, for instance, might be positioned by a sketch constraint that ignores the "hole_spacing" parameter the engineer believes controls it. A fillet radius might be hard-coded on one feature and parametric on another of the same name. In both cases the model looks parametric in the tree but is not. According to the skill, this failure does not show up until variant generation is already running, which is why the check happens beforehand.